A founder describing an agent idea gets room to talk before any suggestions, reshaping or menus appear: their first answer is met with a single open follow-up. Later turns cover one cluster each, with no more than one open-ended question, and choices that can be enumerated go into AskUserQuestion menus. The conversation itself starts with a couple of warm sentences, 2–3 archetype examples and an open question, while caveats and guardrails wait until they become relevant. Anthropic's launch-your-agent skill for Claude Code is designed to run its Claude Managed Agents interview this way.